**A field guide to the strings in a GitHub Actions WIF setup**

Workload Identity Federation (WIF) lets a GitHub Actions job trade a GitHub-signed identity token for a short-lived Anthropic access token and call the Claude API with it. Most values involved can be recognized by shape.

| What you see | What it is | Where it appears |
|---|---|---|
| `fdrl_...` | Federation rule ID | `ANTHROPIC_FEDERATION_RULE_ID` in the job's `env` |
| `00000000-0000-0000-0000-000000000000` (UUID format) | Organization ID | `ANTHROPIC_ORGANIZATION_ID` |
| `svac_...` | Service account ID | `ANTHROPIC_SERVICE_ACCOUNT_ID` |
| `wrkspc_...` | Workspace ID | `ANTHROPIC_WORKSPACE_ID`, required when the rule covers multiple workspaces |
| `/tmp/gha-jwt` (an example path) | File holding GitHub's token | `ANTHROPIC_IDENTITY_TOKEN_FILE` |
| `sk-ant-oat01-...` | Anthropic access token | `access_token` field of a successful exchange |
| `Authentication failed` | Denied exchange | Message of a `401` `authentication_error` |

The last two rows are the possible outcomes of an exchange. On success, `access_token` arrives alongside `expires_in`, which states the token's lifetime in seconds. That lifetime is separate from the GitHub identity token's, which ends roughly 5 minutes after GitHub issues it. The Anthropic SDK obtains the access token on first use, keeps it cached, and refreshes it automatically before it expires.

On denial, the message text never changes, whichever check rejected the attempt, so it offers nothing to diagnose from. Open the authentication history page in the Claude Console (`platform.claude.com/keys/workload-identity?tab=history`) and find the attempt. In most cases its entry names the deny reason.